**Updated to Claude Code 2.1.83 and Ctrl+F stopped killing my background agents. What changed with the shortcuts?**

Version 2.1.83 moved "stop all background agents" from `Ctrl+F` to `Ctrl+X Ctrl+K`, because the old binding shadowed readline's forward-char. That release also made the actions `chat:killAgents` and `chat:fastMode` rebindable through `~/.claude/keybindings.json`.

Two other shortcut changes shipped with it. `Ctrl+X Ctrl+E`, the readline-native binding, became an alias for opening the external editor, and `Ctrl+G` still works. `Ctrl+L` was changed to clear the screen and force a full redraw, which recovers the display when Cmd+K leaves the UI partially blank. To clear the prompt input, use `Ctrl+U` or press Esc twice.